Reviewing a teammate's request to link PagerDuty to Claude Tag, Siobhan, a DevOps engineer, asks where the key is actually applied when Claude makes a call. She had assumed it would be placed inside the environment where Claude works.

That is not how the Claude Tag PagerDuty connector handles it. A component called the Agent Proxy injects the PagerDuty credential at the network boundary, outside the sandbox. The key is added to Claude's calls to PagerDuty's HTTP API at that boundary rather than within the sandbox itself.

For setup, this means the admin enters the key in the "Claude's API key" field of the connect form, with "Allowed websites" set to `api.pagerduty.com`, or `api.eu.pagerduty.com` for accounts on the EU service region, and the Agent Proxy supplies it from there.